An analyst reading the Activity Feed finds an `inference_hooks_request_denied` activity and wants the internal record behind it. The lookup needs a value present on both sides. In Inference hooks (available only to Claude Enterprise organizations), that value originates with the organization's AI security server, the service that issued the deny verdict, and the activity carries it. The match depends on the server having stored each verdict together with it. The value is `reference_id`.